Support tickets at an online music school keep quoting four-digit numbers that begin with 3. Gareth, who leads the help desk, wants a lookup list so that his staff can tell a password problem from a failed join.

Those numbers are session errors, which occupy the 3000+ range of the `ZoomVideoSDKErrors` enum in the Zoom Video SDK for Linux. The API reference in the Zoom plugin from Anthropic's `knowledge-work-plugins` repository lists eleven of them:

```cpp
// Session errors (3000+)
ZoomVideoSDKErrors_Session_Join_Failed = 3001,
ZoomVideoSDKErrors_Session_No_Rights = 3002,
ZoomVideoSDKErrors_Session_Already_In_Progress = 3003,
ZoomVideoSDKErrors_Session_Dont_Support_SessionType = 3004,
ZoomVideoSDKErrors_Session_Reconnecting = 3005,
ZoomVideoSDKErrors_Session_Disconnecting = 3006,
ZoomVideoSDKErrors_Session_Not_Started = 3007,
ZoomVideoSDKErrors_Session_Need_Password = 3008,
ZoomVideoSDKErrors_Session_Password_Wrong = 3009,
ZoomVideoSDKErrors_Session_Remote_DB_Error = 3010,
ZoomVideoSDKErrors_Session_Invalid_Param = 3011,
```

On Gareth's list, 3001 is `Session_Join_Failed`, and the two password codes are 3008 (`Session_Need_Password`) and 3009 (`Session_Password_Wrong`). He also marks 3005 as `Session_Reconnecting`, 3006 as `Session_Disconnecting` and 3007 as `Session_Not_Started`.